**"The path to an AI-native SDLC" on repo maps for modern apps**

"The path to an AI-native SDLC," Anthropic's December 2026 article on AI across the software development lifecycle, recommends a repo map for modern apps that a team changes often. The team asks Claude to read the repo and draft the map. The repo owner then corrects the draft and merges it so that later steps can use it. Four topics belong in the map:

- The main areas of the code
- How to build and test each area
- The team's conventions
- Common problems for new engineers